A conversation can move from one account to an unlinked account, keep working, and still lose the model's earlier reasoning. With Claude Fable 5.2 and Claude Mythos 5.2, this happens because thinking blocks stay with the account that generated them. Only that account, or one linked to it, can use them. A request sent by any other account completes successfully, but the API has already dropped the foreign thinking blocks, so they never reach the model.